If you marked an organization **Customer use** by mistake while getting Enterprise Frontier Safeguards (beta, Claude Platform), the Verification Portal won't let you return it to team-only **Internal use**. Nor can you remove a record that it doesn't process protected health information (PHI). Moving from **Internal use** to **Customer use** is also out of your hands in some cases, for instance when the organization has any form of zero data retention or Cyber Verification Program access, or its company accepted the terms. All of these changes go through Anthropic support.